**Claude goes silent in Slack and pairings are refused**

When Claude no longer replies in Slack and attempts to pair another workspace are refused, one cause is that the organization moved to a restricted compliance configuration, such as Zero Data Retention, after Claude Tag was paired. The data stored before that move is still held, since adopting the configuration erases none of it. Deletion happens when each workspace is disconnected.